Every Friday, Wen hosts a lunchtime viewing for the developers at a logistics startup. He has five weeks to fill and wants talks delivered by Anthropic's own staff on coding tools and agents.

The recordings from Code with Claude San Francisco, which took place on May 6, 2026, give him one for each week. Dickson Tsai presented "What's new in Claude Code." Mahesh Murag spoke on "Memory and dreaming for self-learning agents," and Lucas Gonzalez gave "The expanding toolkit." Jess Yan and Lance Martin shared "How to get to production faster with Claude Managed Agents." For the final Friday there is the "Live coding session with Boris Cherny and Jarred Sumner." All seven speakers are listed as being from Anthropic. Wen can find each talk by its title on the event page at claude.com/code-with-claude/san-francisco.